When a build fails on a line that loops asynchronously over the Claude API's model list call, check what the call hands back. The Anthropic C# SDK gives a task that resolves to a page, and a task cannot be enumerated asynchronously. The fix is a separate statement that awaits the task and stores the page before any loop begins. The type behind the error is `Task<ModelListPage>`, the return type of `client.Models.List()`.

```csharp
AnthropicClient client = new();

var page = await client.Models.List();   // await the Task<ModelListPage> first
await foreach (var m in page.Paginate())
{
    Console.WriteLine(m);
}
```